For keeping an append-only record of client communications, one record per case, the legal-clinic plugin in Anthropic's Claude for Legal provides `/legal-clinic:client-comms-log`. Routine letters to clients are built from templates by the client-letter and plain-language-letters skills, both reached through `/legal-clinic:client-letter`. Taking in a client in a structured way, with cross-area issue spotting, is done with `/legal-clinic:client-intake`.